**Q: I noticed something called Base44 in Claude's marketplace. What does it actually do?**

The Base44 connector appears in the claude.com marketplace under the tagline "Build and manage Base44 apps", and that line is a fair summary of its purpose. It lets you create, edit and manage Base44 apps directly from Claude. Base44 itself is an app builder, so the connector is the link between a Claude conversation and the apps that Base44 generates. New apps can be started from Claude, and apps that already exist can be changed and managed from the same place. The marketplace page offers an "Add to Claude" button for the connector.